**`ToolError` in a browser toolset URL policy**

`ToolError` is how a URL policy refuses an address in the browser toolset, in beta in the Python and TypeScript SDKs. When the policy raises it, `navigate` doesn't run and Claude reads the error's message. A policy that returns nothing allows the URL. In this Python pattern, `is_allowed` is your own function that returns a boolean:

```python
from anthropic.tools import ToolError
from anthropic.tools.browser import BetaURLContext

def url_policy(context: BetaURLContext, url: str) -> None:
    if not is_allowed(url):
        raise ToolError(f"blocked: {url} is not on an allowed host")
```

TypeScript code throws the error, importing both names from `@anthropic-ai/sdk/helpers/beta/toolsets`.